An occupancy calendar and rate moves over date windows serve operators, while customers get an itinerary component and inventory bound to dates: that combination is the travel example of the open-source Claude for commerce blueprint. A different sample uses the built-in components for memory, checkout, cart, plans, comparison, and search, and gives operators staged listing fixes and restocks, a daily digest, and a read-only analysis delegate working over a SQL view. That one is the retail example. Both use fictional data.